**Change request: turn on EFS in an existing customer workspace**

**Summary.** Enable Enterprise Frontier Safeguards (EFS) in a Claude workspace that is already linked to a customer, meaning it is tied to that customer's user profile. The customer holds the bucket.

**Preconditions.**
- The workspace is not on Legacy zero data retention, so the in-place Admin API procedure applies.
- The Admin API credential used for the change can attach storage.

**Step 1: check what changes.** The implementer reviews what turning on EFS changes. This workspace carries live traffic, so the review also has to cover when and where Access Transparency turns on. That second item is required whenever traffic is present.

**Step 2: attach the bucket.** A single request does all of the following:
- attaches the customer's bucket;
- turns off Anthropic Human Review;
- sets `transcripts_storage` to the bucket given for `safeguards_storage`.

**Step 3: attach any key.** This customer uses no key, so there is nothing to do. The step stays in the template for customers who have one.

**Note for approvers reading the diff.** The provisioning script is written with the Java SDK, where the two storage fields appear as `safeguardsStorage` and `transcriptsStorage`. PHP uses the same spellings. Approvers who work in C# or Go will know them as `SafeguardsStorage` and `TranscriptsStorage`.

**Approval questions.**
1. Do both storage fields refer to one bucket?
2. Is Anthropic Human Review turned off in the same request as the attachment?
3. Has the implementer confirmed reading about Access Transparency timing?